**Normalizing scan error codes before a lookup**

One lookup table can serve both spellings of a plugin scan error if hyphens are converted to underscores first. `reason` can also be `null` on an `errored` content scan, so this Python helper handles `None`:

```python
def normalize(reason):
    if reason is None:
        return None
    return reason.replace("-", "_")
```

The two spellings exist because the Plugins API returns values such as `scan_did_not_finish` with underscores, except to a request that sends the `ce-plugins-2026-09-01` beta, which gets hyphens in their place. A table keyed only on underscores misses every hyphenated value.